**For Google Cloud, the project number is the thing I paste into Anthropic's link form, correct?**

Use the project ID, not the project number. In the Verification Portal, open https://portal.anthropic.com/linked-accounts, click **Link account**, select your cloud, enter the account's ID, and click **Next**. Each cloud asks for something different:

- **Google Cloud:** the project ID.
- **AWS:** the 12-digit account ID, followed by an answer to **Which kind of AWS account is this?**
- **Microsoft Azure:** the subscription ID and the directory (tenant) ID.

The portal then shows the setup for that account. The number does appear later: once linked, a Google Cloud project is listed in the portal by its project number.